A passing signature check alone can't show that you have the Claude Enterprise MCP tunnel release you meant to deploy, since older signed releases pass as well. That is why the values you verify shouldn't be read from the registry. Four values are needed: the chart version plus the chart, gateway, and client digests, each digest beginning with `sha256:`. Take all four from the MCP tunnel releases page.